**Telling who invoked a browser tool call**

A browser tool call in the Claude beta Messages API can come straight from the model, or it can be made by a server tool working on the model's behalf. Blocks whose `toolset_name` is `"browser"`, for example `BetaBrowserNewTabToolUseBlock` and `BetaBrowserReadConsoleToolUseBlock`, have a place to state which of those two parties was responsible. That place is the optional `caller` field, whose type is `BetaToolUseCaller`, declared as follows:

```
caller: optional BetaToolUseCaller
```